**Q: My Claude Code plugin needs to keep some state between versions. Where does that go, and can the agents I ship with the plugin be limited at all?**

Claude Code 2.1.78 addressed both needs. It added the `${CLAUDE_PLUGIN_DATA}` variable for a plugin's persistent state, and what you store there survives plugin updates. Removing the plugin does not wipe that state without asking, because `/plugin uninstall` prompts before deleting it. For agents shipped inside a plugin, the same release added frontmatter support for three fields: `effort`, `maxTurns` and `disallowedTools`. You set them in the agent file's frontmatter.